**Q: My understanding is that Common Room's compose-outreach skill wants emails kept to five sentences at most. Is that right?**

Yes. The formats guide in the Common Room plugin's compose-outreach skill gives the total length of an outreach email as "3-5 sentences max. No paragraphs." Within that limit the email has to fit an opening that acknowledges the specific signal about the prospect, a Value Bridge of 1-2 sentences linking that signal to something the sender can help with, and one low-friction ask. The guide's example email body is four sentences long, ending with "15 minutes this week?" Multi-paragraph messages with multiple asks also appear on the guide's list of things to avoid on all channels.